**Listing only pending, approved or denied spend limit increase requests**

With no status filter, the Claude API's List Spend Limit Increase Requests endpoint returns every status together. To get just the denied ones, pass `"denied"`; the other two accepted choices are `"pending"` and `"approved"`. These values make up the type `SpendLimitIncreaseRequestStatus`, and they are supplied as an array. The optional query parameter on `GET /v1/organizations/spend_limit_increase_requests` that receives them is `status[]`.

```
GET /v1/organizations/spend_limit_increase_requests?status[]=denied
```